# Decision guide: default or custom filtering in the Claude Code Security Reviewer

Teams that run the Claude Code Security Reviewer GitHub Action (anthropics/claude-code-security-review) can choose how it filters out false positives, meaning findings that do not correspond to real vulnerabilities. The questions below follow the action's documentation.

**Have you seen false positives yet?** If not, begin with the defaults. When no custom file is provided, the action applies its default instructions, a comprehensive set of exclusions and criteria that the documentation describes as tuned to work well for most applications. The recommended path is to start there and make modifications based on the false positives you encounter.

**Does your organization differ from the general case?** The documentation notes that every organization has unique security requirements, technology stacks and threat models. The `false-positive-filtering-instructions` input exists so that a team can supply its own criteria.

**What kind of change do you need?** Four customizations are listed as common:

| If the situation is | The customization is |
|---|---|
| Some findings don't apply to your tech stack | Technology-specific exclusions |
| Security controls exist at the infrastructure level | Infrastructure assumptions |
| Your compliance needs call for adjusted criteria | Compliance requirements |
| The filtering should reflect your team's security practices and tooling | Development practices |

**Should you use this action at all?** The repository's README carries a note recommending the Claude Security plugin's GitHub Action instead of this one.